**Reading Claude's answer without assuming it comes first**

Python code that takes the first element of a Messages API response's `content` may land on a `thinking` block, because a model that thinks, such as Claude Sonnet 5.6, can place one ahead of the answer. Looking at each block's `type` finds the answer wherever it sits. Given a `message` returned by `messages.create` in the `anthropic` SDK, this expression returns the text of the first block whose type is `text`:

```python
answer = next(block.text for block in message.content if block.type == "text")
```